**Q: How did Graphite decide which AI model to use for code review? I'm curious about the test itself.**

Graphite, the developer platform, ran leading AI models through an evaluation framework of 500 pull requests. The set included both synthetic and real-world examples containing known bugs that even experienced engineers struggled to spot. According to Anthropic's case study, Graphite found that only Claude met its standards for code review. Alyssa Baum, Lead AI Engineer at Graphite, explained: "Claude was especially good at code understanding, which for code review is incredibly important." The Claude version that the case study singles out as a decisive breakthrough for Graphite is Claude 3.5 Sonnet.